Support agents at a university registrar's office keep telling students to click "the small link under the table, no, the other one." Their manager, Kwame, wants agents to be able to mark the spot on the page, and wants students to point back at what confuses them.

The office's site uses the Zoom Cobrowse SDK, which calls these drawing tools annotations. They are enabled separately for each role in the settings object given to the SDK at initialization: `allowAgentAnnotation: true` lets the agent draw, and `allowCustomerAnnotation: true` lets the customer draw. Kwame wants both, so his developer sets both.

```javascript
const settings = {
  allowAgentAnnotation: true,      // Agent can draw
  allowCustomerAnnotation: true    // Customer can draw
};
```

This object is the first argument to `ZoomCobrowseSDK.init` on the customer's page, where the student is the customer.